**Q: Our warehouse gets pallets with everything jumbled together. How did Montgomery County Food Bank use Claude to deal with that kind of thing?**

Claude parsed exports from the food bank's older inventory system and showed which items in mixed loads were worth sorting in house. The food bank then sent pallet-size cartons of the rest to other agencies, which could sort them instead, so its own staff and volunteers stayed focused on food. The Claude case study explains why this mattered: roughly 25% of inbound pounds were non-nutritious, from paper goods to bicycles to pool floats, and the food bank's earlier default had been to sort everything.